**Data Claude receives from an iOS simulator**

Simulator access in Claude Code Desktop, part of the iOS Simulator pane's public beta on macOS, lets Claude receive screenshots of the device along with app debugging data, such as the text of the elements on its screen. Claude's screenshots of the device are sent to Anthropic and kept under your normal conversation retention settings. For that reason, don't sign in to real accounts on a simulated device that Claude uses.